**What `recalc.py` does with a file**

`recalc.py`, part of the xlsx skill in the Excel demo agent of anthropics/claude-agent-sdk-demos, recalculates all formulas in the file passed to it, using LibreOffice. It also checks for spreadsheet errors, with #REF! and #DIV/0! among the kinds it looks for. The script's result is JSON that contains the error details. It is invoked as `python .claude/skills/xlsx/recalc.py <excel_file> [timeout_seconds]`.